sec-default is a mod that ships inside Claude Code, meaning a plugin whose behaviour lives in a hooks module, and it is the security default for organizations. Its source is in the `mods` folder of the anthropics/claude-code GitHub repository. Seated outermost in the hook chain, it keeps an organization's classic hooks, managed CLAUDE.md and rules, settings, MCP allowlist, deny rules and permission prompts out of reach of the user tier, where the plugins a person installs sit. It also keeps a person's mod from carrying out the model's call before the permission check allowed it. Everything else passes through untouched.